One language tutoring app uses the same student notes in two kinds of run: planning lessons and grading homework. The developer wants different directions about those notes each time without editing their general description. The notes are in a Claude Managed Agents memory store (public beta), a text document collection that persists across sessions. The optional `instructions` field on the session's `memory_store` resource carries guidance specific to that session, in addition to the store's `name` and `description`. It holds at most 4,096 characters. A grading session in the Python SDK could start like this:

```python
session = client.beta.sessions.create(
    agent=agent.id,
    environment_id=environment.id,
    resources=[
        {
            "type": "memory_store",
            "memory_store_id": store.id,
            "instructions": "Check past mistakes before grading. Record new ones.",
        }
    ],
)
```